A data scientist began a quick coding experiment without picking a folder, deleted the session, and two days later wants a script back. In Claude Desktop on third-party (3P), Code sessions started without choosing a folder get a private working folder in `scratch-workspaces/`, inside the application-data directory. After a user deletes such a session, the app removes the folder and its files about a week later, so his script can still be there. Automatic deletion of idle sessions gives no such delay: the folder is deleted with the session. A folder still used by another session stays. So does one that a scheduled task runs in, unless automatic deletion deletes the session. Where `codeSessionRetentionDays` is set, that folder stays only while the task's creation or last run falls within the period.